The Model Hardware Standard (MHS) research preview, announced on Aug 27, 2026, was opened to a first group of scientific research labs and advanced manufacturers. Access was by application, and Anthropic's Claude changelog invited readers to apply. MHS itself is a shared specification for AI agents to safely operate physical devices, including lab and manufacturing instruments such as microscopes and robotic arms.